**Claude Code keyboard shortcuts**

Four shortcuts save time in a Claude Code terminal session:

- `/` shows the commands and skills available to the user.
- Tab performs command completion.
- ↑ (the up arrow) brings up command history.
- `Shift+Tab` cycles permission modes, the setting for which actions Claude can take without asking first.

Tab alone and `Shift+Tab` do different jobs, since the first completes commands and the second changes the session's permission mode.